**Do I resend the whole mode description every turn to keep my orchestration mode active?**

The Python orchestration-mode example for the Claude API doesn't. Its `ModeAgent` class toggles a session-level mode for default subagent fan-out using mid-conversation system messages, which need a model and platform that support them. It has three notices:

- `MODE_ENTER` is the full mode text, sent on entry.
- `MODE_REFRESH` is a single line, sent every `TURNS_BETWEEN_REFRESHERS` user turns while the mode is on.
- `MODE_EXIT` is the notice that the mode has been turned off.

A counter, `_turns_since_reminder`, increases once per user turn. Sending either the full text or a refresher sets it back to zero, and the next refresher goes out when the counter reaches `TURNS_BETWEEN_REFRESHERS`.